**Q: A turn was taking ages in the assistant-ui Managed Agents app, so I closed the tab to cancel it and planned to resend. That kills the run, doesn't it?**

It doesn't. In the assistant-ui × Claude Managed Agents quickstart from anthropics/claude-quickstarts, closing the tab or navigating away only drops the SSE response, the event stream that feeds the browser. The agent keeps working server-side, and its reply is waiting in the history when you come back. To actually stop the work, use the stop button in the composer, the message input, which sends a real `user.interrupt` event to the session. Skip the resend as well: the setup guide warns that resending a message to "fix" a slow turn queues a duplicate.